**`@JsonProperty` versus `@JsonPropertyDescription`: same thing, long and short form?**

*I keep my fields private. I described one with `@JsonPropertyDescription` and figured that also registers it as a tool parameter in the Anthropic Java SDK.*

These are two different annotations. `@JsonProperty` includes a non-`public` field or getter method in the JSON schema generated for the tool's parameters. `@JsonPropertyDescription` gives a tool parameter a detailed description. For a private field that should appear in the schema and carry an explanation, use both:

```java
@JsonClassDescription("Get the weather in a given location")
static class GetWeather {

    @JsonProperty
    @JsonPropertyDescription("The city and state, e.g. San Francisco, CA")
    private String location;
}
```

The SDK derives the schema from the class that you pass to `addTool()` on the builder of the beta `MessageCreateParams` class.